Search results for state Medicaid manuals are full of acronyms, and a new compliance trainee cannot tell which ones point to an official provider-policy page. The fraud-detection skill in Anthropic's healthcare plugin (GitHub repository anthropics/healthcare) keeps a short list of such names. Its state policy crawl instructions, `state-policy/CRAWL.md`, give these common patterns for a state Medicaid agency's provider-manual or policy-guidelines index: `eMedNY` (NY), `TMHP` (TX), `Medi-Cal` (CA), `AHCA` (FL), `HHSC`, `DMAS`, `MassHealth`, `TennCare` and `AHCCCS`. The list belongs to the step in which Claude discovers a state's index URL by web search, where the goal is the agency's own index rather than a CMS.gov or KFF summary page.